**Finding out which model and tools a `claude -p` run has**

A script that launches Claude Code non-interactively often needs to know what the session contains: which model, which tools, which MCP servers, and which loaded plugins. With `--output-format stream-json`, one event carries all of this metadata, and its name is `system/init`. It arrives as the stream's first event when no startup events come before it. Since startup events can take the opening positions, a parser cannot assume that line one is always `system/init`.